Every research session with an assistant used to go the same way for Tomás, a chief of staff: paste one document, read the answer, work out the next thing to look up, paste again. He was doing the detective work and the assistant was only reading.

Claude Cowork removes that step-by-step steering. Once Tomás gives it a starting point, it follows leads across his connected tools without direction at each step. It takes search terms from what it finds, follows the people it encounters to their updates, and follows those updates to the data they reference. Where two sources disagree, it reconciles them. Claude can keep this up across as many steps as the task requires, so when it starts building Tomás's presentation, it is working from evidence it gathered and cross-referenced itself.